**Is `capabilities` on a Claude model a flat list of feature names? I expected something like `["vision", "thinking"]`.**

No, the Models API returns it as a nested structure. Its entries include `image_input`, `structured_outputs`, `thinking`, `effort` and `context_management`. To get a yes or no, follow the path to the feature you care about and read the `supported` flag at the leaf.

Some paths are short and some go deeper, as this Python SDK code shows:

```python
m = client.models.retrieve("claude-opus-4-8")
if caps := m.capabilities:
    caps.context_management.supported
    caps.structured_outputs.supported
    caps.effort.max.supported
    caps.thinking.types.adaptive.supported
```

In raw JSON the same idea looks like `"image_input": {"supported": true}`. The Python `capabilities` object can be `None`, which the `if` handles, and some individual entries can be `None` too.